**Q: Our Claude Enterprise org has the HIPAA configuration applied. Web search works in Claude Code, but Cowork won't search. Is it blocked for HIPAA reasons?**

It isn't blocked, only off by default in Cowork. The HIPAA configuration is the organization setting that brings Claude Code (local mode) and Cowork (local mode) under your Business Associate Agreement (BAA) with Anthropic. Local mode means sessions on a member's own computer: the terminal, the Code tab of Claude Desktop, or Cowork in Claude Desktop.

With that configuration applied, web search is covered under the BAA in both products. Claude Code members have it without any action from an Owner. In Cowork, an Owner has to turn on **Web search** in **Organization settings > Capabilities** before members can use it.